**`CLAUDE_RUNNER_SKIP_GIT_VERIFY`**

`CLAUDE_RUNNER_SKIP_GIT_VERIFY=1` tells the Claude Code self-hosted runner to skip the `.git` presence check that follows a `checkout` hook. Set it when your hook materializes a non-git source. The variable is unset by default and is read from the environment only. The runner is the process that executes Claude Code cloud sessions on your hosts in a self-hosted environment, which is in public beta on Team and Enterprise plans.